Phoenix by HG Insights, a plugin in the Claude marketplace, gives Claude access to two kinds of business-to-business (B2B) data, according to its listing. Technographic data describes which technologies a company uses, and firmographic data describes the profile of the company itself. The listing says that this access enables analysis in three areas: technology adoption, competitive intelligence and market insights.